**Anatomy of one agentic turn, request by request (Python SDK)**

With Claude API task budgets (beta), the budgeted unit is the agentic turn: all of Claude's work in response to a user message that has no tool results. A turn can take several requests. Each one looks like this, with the tool definition left out for brevity:

```python
with client.beta.messages.stream(
    model="claude-opus-5-6",
    max_tokens=128000,
    output_config={
        "effort": "high",
        "task_budget": {"type": "tokens", "total": 100000},
    },
    messages=messages,
    betas=["task-budgets-2026-03-13"],
) as stream:
    response = stream.get_final_message()
```

`effort`, which sets how thoroughly Claude reasons per step, and `task_budget`, the advisory allowance for the loop, are neighbours within `output_config`.

In Anthropic's repository-audit illustration, three such requests share the 100,000 tokens:

- *Opening.* `messages` holds the user's request. Claude calls the `bash` tool and stops with `stop_reason: "tool_use"`.
- *Middle.* The client runs the command and sends the whole history again, plus a user message with a `tool_result` block. That block continues the turn. Claude issues a second tool call.
- *Closing.* The history goes out a third time with the second result. Claude writes its report and stops with `stop_reason: "end_turn"`.

By the end, the user's message has been transmitted three times and the first assistant message twice, yet the budget counted each one a single time.

The code has no `remaining` field because this loop never shortens its history, so the server can track the countdown alone. A client that summarizes or rewrites earlier messages would add it, as in `"task_budget": {"type": "tokens", "total": 128000, "remaining": 128000 - tokens_spent_so_far}`, where `tokens_spent_so_far` is the client-tracked usage of the removed messages.